`voice-profile.md`, the shared voice file in Anthropic's Small Business plugin, requires that a profile of the owner's writing be specific enough to imitate. It dismisses a description like "Friendly and professional" as useless, on the grounds that it describes every business email ever written. After a worked example for a sample owner named Ray Okonkwo, the file sets its standard: "Anyone reading that profile can write as Ray. That is the bar."